**Mistaken assumptions about `auto` and approvals, corrected**

These beliefs turn up in code written for permission policies in Claude Managed Agents (beta). Under the `auto` policy, the server allows a tool call, denies it, or pauses it for your approval.

*"My client has the last word on every call."* It decides only calls whose `evaluated_permission` is `ask`. When the server has denied a call under `auto`, that result stands: a `user.tool_confirmation` event aimed at it comes back as a 400 error.

*"A custom tool's description has no bearing on permissions."* For a custom tool under `auto`, the name and description are what the server relies on. State the change that the tool makes. A tool called `add_ticket_note` is well served by "Add an internal note to one support ticket and return the note ID."

*"The session always goes idle when it needs me."* A session with async tools can keep doing other work while a call awaits confirmation, and its `session.status_idle` event might never arrive. The dependable trigger there is the call's tool-use event: respond when it shows up, with its ID.

*"Approved calls start in the order they were requested."* With async tools, a call that you allow can start even though an earlier call has not been answered.

*"Approving a call takes custom code."* The terminal command `ant beta:sessions connect` presents the waiting call and sends the `user.tool_confirmation` event for you once you pick allow or deny.

*"The event stream is the only way to learn about a pause."* An application can also subscribe to webhooks, which deliver a notification when a session pauses for input.